**What topics are in Claude Academy's AI Fluency course?**

"AI Fluency: Framework & Foundations" covers each of the four core competencies of the AI Fluency Framework, which are Delegation, Description, Discernment, and Diligence, together called the 4Ds. In addition to those competencies, the course takes up key technical and practical concepts. AI Fluency here means the ability to collaborate with AI in effective, efficient, ethical, and safe ways, and the 4Ds are the center of the framework built around that ability. Throughout the course, you practice the material by working directly with a language model.